**I'm new to administering our Claude Enterprise organization. What kind of key do I need to read a Plugin's installation settings through the API?**

The Plugins API's List Plugin Installation Settings endpoint, `GET /v1/organizations/plugins/{plugin_id}/installation_settings`, accepts two kinds of credential. The first is an Admin API key that carries either the `read:plugins` scope or the `read:org_audit` scope. The second is a Compliance Access Key with the `read:compliance_org_data` scope. One condition applies to that second option: `read:compliance_org_data` is accepted only while the Compliance API is enabled. An Admin API key needs just one of its two scopes. Note that organizations with HIPAA readiness enabled cannot use the Plugins API at all.